**Q: I thought the heading scale for MCP Apps in Claude stopped at 20px like the text scale. I want a larger title. How big do headings go?**

Headings go up to 36px. The heading tokens, CSS custom properties that an MCP App receives from the host client, follow the patterns `font-heading-<size>-size` and `font-heading-<size>-line-height` across seven steps:

| Step | Size | Line height |
| :- | :- | :- |
| xs | 12px | 1.4 |
| sm | 14px | 1.4 |
| md | 16px | 1.4 |
| lg | 20px | 1.25 |
| xl | 24px | 1.25 |
| 2xl | 28px | 1.1 |
| 3xl | 36px | 1 |

For the largest title, set `font-size: var(--font-heading-3xl-size)` and `line-height: var(--font-heading-3xl-line-height)`.